Data that never reaches your bucket has no fallback copy: it doesn't move to Anthropic-managed storage, and after deletion no one can bring it back. That deletion follows the end of Anthropic's retries, by about 72 hours after the request. Your own deadline is earlier, at about 46 hours from the request, and the workspaces must stay on the bucket while you repair it. These limits govern failed writes to customer-owned storage in Enterprise Frontier Safeguards (EFS), which is in beta on Claude Platform.